A channel that isn't set up in Claude Tag stores no settings of its own, so it follows its Slack workspace. The Claude Tag API (beta, Claude Enterprise organizations only) leaves such a channel out of its channel lists. To learn what applies there, read the workspace with inherited values, or call List Slack Workspaces with `include_inherited` set to `true`, as that parameter is spelled in the Python SDK.